**Is there a slash command that helps port a repo to Claude Opus 5.6?**

Yes, `/claude-api`. Give it this prompt to have Claude migrate an existing project:

```text
/claude-api migrate this project to claude-opus-5-6
```

To see the incompatibilities without touching any files, ask for a list instead:

```text
/claude-api list what breaks moving to claude-opus-5-6. Don’t edit code.
```

The first prompt performs the migration, while the second only checks what would break. That check is useful because a new model ID alone may not be enough: Messages API requests that succeed on your current model can return a 400 error on Claude Opus 5.6. One workable order is to run the listing prompt, read its findings, and then run the migration.